**Design note: adopting existing Claude Tag configuration into Terraform**

*Context.* Our Claude Enterprise organization already has a Slack workspace and an incidents channel set up in Claude Tag, which determines how Claude acts in Slack. We keep our other configuration in Terraform and want to see a plan before Claude's settings change, which are the two situations that Terraform suits. A team running its own pipeline would sync from version control through the Claude Tag API (beta) instead.

*Decision.* We import both objects so that their stored settings are kept.

*Identifiers.* Imports don't use Slack's IDs. A channel is imported by its `slch_` ID, and a workspace by the `slws_` ID that the List Slack Workspaces API returns. A hand-written workspace resource also takes the `slws_` ID as its `id`; the `anthropic_beta_claude_tag_slack_workspace` data source can find it when `find_one_by` supplies `slack_workspace_id`.

*Channel procedure.* We write no resource block and add this instead:

```hcl
import {
  to = anthropic_beta_claude_tag_slack_channel.incidents
  id = "slch_011CZkZmRt4vNq8sHbYw2KdX"
}
```

The command `terraform plan -generate-config-out=channel.tf` produces the resource block, filled with the stored settings, in `channel.tf`. We review that file and run `terraform apply`. The `import` block is then free to be removed.

*Workspace procedure.* The steps are identical, except that `to` is an `anthropic_beta_claude_tag_slack_workspace` address and `id` is the `slws_` value.

*Spend.* For any workspace that we connect in future, someone checks the Claude Tag spend limit before Claude is turned on, since Claude Tag carries no monthly limit of its own until one is saved in claude.ai.